The `/written-consent` skill in Anthropic's claude-for-legal corporate-legal plugin limits what a non-lawyer user can receive. At its Step 4.5 gate, the user is asked whether an attorney has reviewed the consent, and Claude is told not to produce the final signatory-ready draft past that gate without an explicit yes. Three kinds of work remain allowed without the confirmation: research, format extraction, and a marked-DRAFT for attorney review. The skill drafts unanimous written consents of a board or committee.